**Q: Onboarding a new hire to Claude Models on Google Cloud (Anthropic managed) through the `ant` CLI. Should I generate a Claude Console API key for them first?**

A: Skip the key, and skip `ant auth login` too. For Claude Models on Google Cloud (Anthropic managed), `ant` authenticates with Google Application Default Credentials. Their checklist has four items:

1. Set up the Google Application Default Credentials.
2. Give `ant` the project ID and the workspace ID, by flags or environment variables.
3. Leave competing settings unset. An API key, an authentication token, a configuration profile, or Anthropic's federation variables can take precedence over the Google Cloud settings.
4. Run `ant auth status` and confirm that the `Google Cloud` row shows `(active)`. If the IDs were given as flags, pass those same flags to `ant auth status`.